**I set an override row on an upstream that has a `groups` list. The gateway config looks right, but developers see the standard rate with just our discount. Did I miss something?**

This follows from how a Claude apps gateway (Claude Code v2.1.268 or later on the server) builds `modelPricing`, the managed setting that carries `pricing` rates to signed-in developers. When an upstream with a `groups` list is the first upstream that serves a model ID, the gateway adds no override row for that ID.

Developers then see Claude Code's own rate for that ID, times the `multiplier` from your `pricing` block. Claude Code's own rate is the model's standard rate when Claude Code recognizes the ID.